**SDK middleware, the tool runner and async tools**

SDK middleware is a hook in the Anthropic SDKs that runs your code before each request is sent and after its response is received. The tool runner is an SDK helper that handles the tool-use loop, executing your tools when Claude calls them and returning the results. Async tools are a Messages API feature for slow tool calls: you answer the call right away, Claude keeps working, and you send the tool's result when it is ready.